**Decision guide: does the choice of cloud limit use of the Claude Messages API?**

The Messages API is Anthropic's interface for prompting Claude models directly. Teams that have already settled on a cloud provider often want to know whether they can build on it there. The answer for each starting point follows.

*The team builds on AWS.* Three offerings carry the Messages API: Amazon Bedrock, Amazon Bedrock (bedrock-runtime), and Claude Platform on AWS. Each has it available for all models, so Messages API support gives no reason to prefer one of the three over the others.

*The team builds on Google Cloud.* Claude Models on Google Cloud comes in an Anthropic managed variant and a Google managed variant. Both support the Messages API for all models, which leaves the choice between them to other criteria.

*The team builds on Microsoft Foundry.* The Messages API is available there as well, again for all models.

*The team uses none of these.* The Claude API is the remaining option, with the same availability.

Together these make seven platforms, and the Messages API is stable on every one.

A different question does narrow the design: whether the Messages API is the right way to build at all. It is best for custom agent loops and fine-grained control. Claude Managed Agents, a pre-built, configurable agent harness that runs in managed infrastructure, is best for long-running tasks and asynchronous work. The seven-platform list above describes the Messages API only.